**Mid-conversation changes gained in a Claude Sonnet 5.6 migration**

Mid-conversation changes cover two abilities that come with a move to Claude Sonnet 5.6 from Claude Sonnet 5, Sonnet 4.6, Sonnet 4.5, Sonnet 4 or Haiku 4.5. The first is adding system messages after a conversation has begun. The second, in beta, is changing tools partway through. Simply dropping a tool from the request isn't the way to do the second, as that counts as an edit to earlier turns; a beta `tool_removal` block removes a tool instead.